Diego teaches an evening course on market research and has built a practice app in which Claude looks things up online for students. He wants a complete lookup table of the ways a search can fail, so that each failure gets its own explanation on screen.

The list he needs is `WebSearchToolResultErrorCode` in the Claude Messages API. It has exactly six values:

- `"invalid_tool_input"`
- `"unavailable"`
- `"max_uses_exceeded"`
- `"too_many_requests"`
- `"query_too_long"`
- `"request_too_large"`

With one row per value, Diego's table covers every web search error code the type defines. He should copy the strings exactly, keeping `"query_too_long"` and `"request_too_large"` as separate rows, since they are distinct codes.